A tenant usage key is a beta feature of Claude for Government, created in the tenant admin portal. A script that holds one can call the Analytics API and read usage and estimated cost across the organizations in the tenant, either added up into one total or split by organization. The key returns no member names, email addresses, or member IDs. Conversation content, files, and anything that users type into Claude are also outside what it returns.